**Why does `thread` need an opt-in when it's just a body parameter?**

*Seems redundant. I already put the parameter in my Claude Messages API request.*

The two pieces do different jobs. On Claude Platform, a beta header gives you access to experimental features and new model capabilities before they become part of the standard API. Message threads are at that stage: they are in beta on every model that supports them, and their required header value is `message-threads-2026-08-12`.

The `thread` parameter then says what the request does with the conversation kept on the server. `"thread": {"type": "create"}` starts a thread, while `"type": "continue"` with a `previous_message_id` extends one with only the new messages. A threaded request needs both the header and the parameter, and the response is the usual message.